A consultant preparing a walkthrough for plant staff wants to explain what would make the assistant treat a quote request as involving controlled technical information. The `supplier-quote-request` skill in the Claude for Manufacturing plugin lists four ways that restricted data shows up:

- An ITAR or EAR marking in the drawing title block or border.
- A distribution statement, or "export controlled" in a document header.
- A customer program known to be defence, space or controlled, which is captured in `## Plant context` during `onboarding`, the plugin's setup skill.
- A supplier who is not on the plant's cleared list for that program.

Restricted data is one of the skill's two hard stops. Such data must not be assembled into an outbound package without an explicit gate, and the block comes before assembly rather than before sending.